Marta records oral-history interviews for a town library through a custom Windows video app. The text file it saves is cluttered with half-finished phrases, and she asks her volunteer programmer to keep only settled sentences.

The live transcription example for the Zoom Video SDK for Windows, part of the partner-built Zoom plugin in anthropics/knowledge-work-plugins, saves only finished text. It registers a lambda through `TranscriptionManager::SetMessageHandler`, which is where messages get processed, for example saved to a file or analyzed. The lambda calls `SaveTranscript` only when `msg.isFinal` is true:

```cpp
m_transcription->SetMessageHandler([](const TranscriptionMessage& msg) {
    if (msg.isFinal) {
        SaveTranscript(msg.speakerName, msg.text);
    }
});
```

`TranscriptionManager` is the example's wrapper class. It sets `isFinal` when the message type is `ZoomVideoSDKLiveTranscriptionOperationType_Complete`, so interim results, which may change, never reach the saved transcript.